Suppose an MCP server's hostname returns one public address and one address in `192.168.0.0/16`. Claude refuses that connection, since a single non-public result disqualifies the whole answer. It does the same for the other private ranges, `10.0.0.0/8` and `172.16.0.0/12`, for the carrier-grade NAT range `100.64.0.0/10`, and for loopback or link-local addresses. These refusals come from the claude.ai connector requirement that all resolved addresses be globally routable, and they surface as the error "Couldn't reach the MCP server."